**As long as an MCP server keeps sending progress updates, I can keep extending the deadline forever, right?**

Only up to a limit. Under the Model Context Protocol (MCP) specification, version 2026-07-28, an implementation MAY reset a request's timeout clock when it receives a progress notification corresponding to that request, since such a notification implies that work is actually happening. Resetting is a choice, not an obligation.

Endless extension is what the specification advises against. Implementations SHOULD always enforce a maximum timeout regardless of progress notifications, in order to limit the impact of a misbehaving client or server. In practice that means two limits: a clock that progress may reset, and a ceiling that progress never moves.